Teachers on a homework-grading platform are meant to attach answer keys for an agent to read, and later fetch those keys back. The platform runs a self-hosted Claude Managed Agents server on Kubernetes, and the very first upload fails.

Uploads go through the Files API, which is off after installation. Files can't be uploaded until it is set up with a server setting.

Setup doesn't remove every limit, and three remain relevant to the design:

- Clients can't download uploads, even after setup, so the "fetch it back" button can't rely on the server's copy.
- Workers that you start yourself don't get files.
- On Kubernetes, sandboxes get files only after you also turn on copying.

For this platform, that means setting up the Files API, turning on copying, and keeping its own copy of each answer key for teachers to retrieve.